**Q: Am I right that testing a Claude Code slash command should include a huge argument and some awkward paths, not just a plain filename?**

Yes, both appear among the edge cases in the testing guide of the plugin-dev command-development skill (anthropics/claude-plugins-official). For length, it suggests using Python to generate an argument of 10000 `a` characters, with `/cmd` standing in for the command under test:

```bash
> /cmd $(python -c "print('a' * 10000)")
```

For unusual file paths it lists four forms: one relative to the current directory, one relative to the parent directory, one under the home directory, and a quoted path containing spaces.

```bash
> /cmd ./file
> /cmd ../file
> /cmd ~/file
> /cmd "/path with spaces/file"
```